**Q: I'm new to Claude Managed Agents. My session has async tools, and I defined a custom tool that my own code runs. How do I know when to execute it?**

Watch the session stream for `agent.custom_tool_use` events and read the `evaluated_permission` field on each. When the value is `allow`, start the tool right away. There's no need to wait for the session to go idle, and with async tools, where the agent keeps working while calls run, that idle might never come. When the value is `deny`, don't run the call at all.

The third value is `ask`. Your client first allows or denies such a call, and it starts an allowed custom tool once the server echoes the confirmation.